The Claude iOS app offers, in Anthropic's words, "the same intuitive experience as mobile web." Announced on May 1, 2024, the app syncs chat history with web chats, a feature Anthropic listed as "Seamless syncing with web chats." The purpose of the syncing is that users can pick up where they left off across devices.